Darius spent months tuning Cursor on his workstation and is now copying pieces of that setup into Claude Code by hand, one file at a time.

The `/import` command in Claude Code replaces that copying. It brings configuration from OpenAI Codex, Google Gemini CLI or Cursor on his machine into Claude Code, including instruction files, MCP servers, commands, subagents and skills. Its form is `/import [codex|gemini|cursor] [--dry-run] [--yes]`, so Darius runs:

```
/import cursor
```

Importing from Cursor requires Claude Code v2.1.265 or later. The command is not available on Amazon Bedrock, Google Cloud's Agent Platform, Microsoft Foundry or Claude Platform on AWS, nor through a Claude apps gateway. It is also unavailable when feature-flag fetching is turned off. If Darius works under any of those conditions, `/import` is not an option for him.